The `subject_prefix` field of a Claude API federation rule is compared against the subject of the token that a workload presents through Workload Identity Federation. A rule can use it together with the `claims` map or use it with no `claims` map at all. With Microsoft Entra managed identities, a full object ID in this field selects a single subject, because Entra's `sub` values for them are canonical GUIDs of fixed length. That exactness comes from Entra's subject format and is not a general guarantee of the field.